A report that an agent generates in Claude Managed Agents (beta) can reach the Files API without any upload call from the developer. Two things make that happen: the agent has the `write` tool (or `bash`) enabled, and it saves the report in the directory that the Files API captures automatically, `/mnt/session/outputs/`. From there the report is available to list and download. The arrangement does not extend to a self-hosted sandbox, since no such directory exists there.